**Self-test: tokens, cache reads and cutoffs in the Claude lineup**

**1. A corpus counted as 200,000 tokens on Claude Haiku 4.5. What should you expect on Claude Haiku 5.5?**
About 260,000 tokens. Claude Haiku 5.5 shares the newer tokenizer (the scheme that splits text into tokens) of Claude 4.7 and later models. Identical text comes to approximately 30 percent more tokens than on Claude Haiku 4.5.

**2. How many words is 1M tokens?**
It depends on the tokenizer. With the current one, introduced with Claude Opus 4.7, the answer is roughly 555k words, or 2.5M Unicode characters. Models before it fit about 750k words in the same 1M tokens.

**3. True or false: a prompt cache read, which reuses prompt content stored earlier, costs 10% of the base input price on every Claude model.**
False. The share is 10% on models such as Claude Haiku 5.5. It drops to 5% on Claude Opus 5.6, Claude Opus 5.5, Claude Sonnet 5.6, and Claude Sonnet 5.5. It is 2.5% on Claude Fable 5.2, Claude Mythos 5.2, Claude Fable 5.1, and Claude Mythos 5.1.

**4. Among Claude Fable 5.2, Claude Opus 5.6, Claude Sonnet 5.6, and Claude Haiku 5.5, which have the later reliable knowledge cutoff?**
Claude Opus 5.6 and Claude Sonnet 5.6, at October 2026. Claude Fable 5.2 and Claude Haiku 5.5 both stand at June 2026. The term marks the date through which a model's knowledge is most extensive and reliable. Claude Haiku 5.5's training data cutoff is also June 2026.